An IT consultant builds account-management scripts for two clients. A game studio runs its organization at `platform.claude.com`, and an architecture firm runs its organization at `claude.ai`. He wonders whether to ask both for the same kind of credential.

The right admin credential depends on where the organization is managed. The game studio has a Claude Console organization, so it can supply either a Console Admin API key or a token with the `org:admin` scope. Both reach the whole organization.

The architecture firm has a Claude Enterprise organization, which uses an Enterprise Admin API key. That key reaches only what its scopes allow, a scope being a permission attached to the credential. For the firm's script, he therefore checks that the key's scopes cover the work. The studio's Console Admin API key has no scopes to choose.